Race day is over, and a running club's results tool has Claude build an `.xlsx` of finishing times using Anthropic's `xlsx` Agent Skill on the Messages API. Now the organiser needs the file attached to an email, and the developer has to get it onto their own server.

Files that Agent Skills generate, such as `.xlsx` or `.pptx`, are written inside the container where the code execution tool runs. The response carries a file ID for each one. Fetching a file is a second step, done by handing that ID to the Files API. In Python:

```python
downloaded = client.files.download(file_id)
```

Over plain HTTP, the same download is `GET /v1/files/{id}/content`. If a request produces several files, say a results sheet and an awards deck, each has its own ID to pass to the Files API.